Channel memory is a Claude Tag feature holding the instructions Claude keeps for a single Slack channel. Claude reads those instructions in every session in that channel, and since each thread is its own session, they carry from one thread to the next. It is the right place for any instruction meant to persist beyond one thread, as opposed to a one-off correction posted as a thread reply.